Claude Managed Agents is outside the reach of client-side fallback. That beta feature, in which the Claude SDK retries a refused request on the next model of a developer's list, is offered for the Messages API alone. An agent turn that ends in a refusal therefore isn't passed to a fallback model by the SDK middleware. The developer handles that refused turn separately, following the Refusals and fallback guidance for Managed Agents.